Some non-disclosure agreements let the party that receives confidential information keep using whatever it remembers without aids. The wording can be limited to "unaided memory" or can stretch to notes and copies. When Claude triages such an agreement with the commercial-legal plugin from Anthropic's claude-for-legal repository, the nda-review skill directs it to find the team's answer in `~/.claude/plugins/config/claude-for-legal/commercial-legal/CLAUDE.md`, and to put the question to the user when the playbook there says nothing on it. The provision is called a residuals clause.